`Local Storage/` in the application-data directory of Claude Desktop on third-party (3P) can hold the text and file paths of a Claude tab message that failed to send, or that Claude hadn't read when the app quit. `IndexedDB/` can hold that message's pictures in Claude Desktop 20.3155.0 or later. The app keeps the message and its pictures until the user sends or discards the message, for about a week at most. In Claude Desktop 20.10192.0 or later, that limit is up to 37 days, in some cases even after the task is deleted.